`solver_heuristics.md`, in Anthropic's math-olympiad plugin, says that answers involving √n or log n often come from a structure that is not the obvious symmetric one, because the diagonal, the identity or the "natural" choice frequently gives the worst case. Pure-reasoning solvers are told to try breaking the symmetry on purpose, for example by spreading gaps out or trying sequences that are not constant or linear. Deep-mode agents are told to brute-force n=3..8 before theorizing; a fit of n+c√n rather than cn signals √n-sized blocks.